**The note body of a transparency log checkpoint**

The note body is the signed portion of a checkpoint from the Access Transparency transparency log (beta, Compliance API). It consists of every byte that precedes the blank line, and its trailing newline counts as part of it. Besides the origin, tree size and root hash, the body can hold extra lines after the root hash. The signature covers those extra lines too, and a verifier that does not understand one of them ignores it.